IT teams and admins on Claude Enterprise plans gained a new way to look at how their organization uses Claude on September 10, 2026. On that date Anthropic announced a beta release, tagged for IT and admins and limited to Enterprise accounts, of a reporting feature covering Claude usage, cost and friction. That feature is called smart reports.